The Python worker behind a sheet-music shop's program-notes generator already calls Claude. An orchestra wants to cover its own usage, so the developer links a second, self-owned organization as a rehearsal and needs the call that charges it.

Linked billing, a beta Claude API feature, does this through the Python SDK's beta client, running as the vendor's operator service account:

```python
client = anthropic.Anthropic()

message = client.beta.messages.create(
    model="claude-opus-5-6",
    max_tokens=1024,
    messages=[{"role": "user", "content": "Hello, Claude"}],
    betas=["user-profiles-billing-2026-10-01"],
    user_profile_id="uprof_01HV9Z",
    billing_policy={"type": "billing_policy", "bill_to": "user_profile"},
)
```

`betas` sends the header that `billing_policy` requires, `user_profile_id` names the profile holding the customer's connection, and `bill_to` makes that customer pay. The rehearsal isn't free: a test customer is charged real money, like any other. A wrong ID that belongs to another linked customer bills that customer with no error.